**Q: My agent ignored a document I attached in Claude Managed Agents. Sometimes I see `media_processing_failed_error`, other times `file_not_found_error`. Aren't they the same thing?**

The outcome is the same, but the causes differ. In the beta Managed Agents API, both `session.error` types mean the agent went on without an image or document. A `media_processing_failed_error` means the content could not be read. A `file_not_found_error` means the File behind the image or document no longer exists, or the session cannot access it.

For the first, look at the content itself. For the second, check whether the File still exists and whether this session has access to it. Both errors carry `message`, `retry_status`, and nullable `event_id` and `content_index` fields.